**Finding when JIT provisioning was switched on or off in Claude Enterprise**

An Owner or Primary Owner of a Claude Enterprise organization who wants to see when JIT provisioning was turned on or off can export the audit logs, which cover the past 180 days. Whether the feature is enabled appears in the event info field `jit_provisioning_enabled`, and `created_at` gives the time the log was written. The rows to look for have `org_jit_toggled` in the `event` column. This event lists its entity type as n/a and has a date added of 2024-09-04.